**Three Compliance API paths for on-device sessions**

The Compliance API added three endpoints on August 11, 2026, for Cowork and Claude Code sessions running on users' own machines:

```
GET /v1/compliance/apps/sessions/local
GET /v1/compliance/apps/sessions/local/{session_id}
GET /v1/compliance/apps/sessions/local/{session_id}/messages
```

In order, they return an organization-wide list, one session's metadata, and its transcript. They launched in beta for Claude Enterprise organizations and needed the existing Compliance Access Key with `read:compliance_user_data`. For those two products, the beta ended on August 26, 2026.